When a verifier recomputes a root hash from an inclusion proof, or checks that today's Access Transparency transparency log (beta, Compliance API) extends a checkpoint saved last week, the computation follows a public standard. Here a checkpoint means the signed statement that commits to every entry so far through a Merkle tree hash, and the second check is called a consistency proof. The algorithms for both kinds of proof, along with the Merkle tree underneath them, are those of RFC 9162 (https://www.rfc-editor.org/rfc/rfc9162).